**The `md5` field of Claude-generated file metadata**

`md5` is a field in the response of the Claude Compliance API endpoint `GET /v1/compliance/apps/chats/generated-files/{claude_gen_file_id}`, which returns metadata for a file that the assistant created via tool use. Its value is the MD5 of the stored file, written in lowercase hex. The type is string or null, and null means that no stored hash is available for the file.